Someone looking in the Claude marketplace for a way to work with Blender's Python API and its documentation through ordinary language will find an entry summed up as a "Natural language interface with the Python API and documentation." That entry is the plugin named Blender, and its page on claude.com is claude.com/marketplace/plugins/blender.